Among the Developer API key types on Claude Platform, the service account key is the one whose identity is a service account. The key acts as that account. It works in one workspace, or in the workspaces where the service account's role allows API use. Archiving the service account is what makes the key stop working, so the key doesn't outlive the account that owns it.